**I've been using `server-side-fallback-2026-07-01` for fallback credit on Claude Platform on AWS. It's all AWS, so that header carries over to Amazon Bedrock, yes?**

Don't count on that. Fallback credit is the Messages API beta that makes retrying a refused request on another model cheaper, and its accepted headers vary by platform. `server-side-fallback-2026-07-01` and `server-side-fallback-2026-06-01` turn it on for the Claude API, Claude Platform on AWS, Claude Models on Google Cloud (Anthropic managed) and Microsoft Foundry.

Neither one is listed as a fallback credit header for Amazon Bedrock, Amazon Bedrock (bedrock-runtime) or Claude Models on Google Cloud (Google managed). When you port the retry to any of those three, switch to `fallback-credit-2026-07-01` or `fallback-credit-2026-06-01`.